**Choosing tools in a unified Claude conversation**

*Do I have to tell Claude which tools to run?*

You describe the result, and Claude uses the tools that the work needs. That's how tasks go in the unified Claude experience, which combines chat and Claude Cowork in one conversation. For a multi-step task, the work can include searching the web, reading your files, or running code, and Claude goes through those steps on its own. Your part is to state the outcome you want, along with the delivery format and the files, links, or apps Claude should work from. The unified experience is on Pro, Max, and Ultra plans, and on Team and Enterprise plans with **Chat and Cowork unified** turned on.